**Will the API warn me if a fallback model can't honor my thinking or effort value?**

*Terse version: silent or loud?*

Silent. In server-side fallback on the Claude API (beta, `server-side-fallback-2026-07-01`), a value that the fallback model doesn't support falls to that model's default, and no error is returned. The visible symptom is a fallback answer that appears to have ignored the effort or thinking setting you chose.

The fix is to set the field on the `fallbacks` entry, the list item that names the fallback model. An entry accepts `model`, `max_tokens`, `output_config`, `speed` and `thinking`. Pick a value that the fallback model supports. One restriction applies: an entry's own `thinking` can't have the type `between_tools`.